Kenji is writing a loop that checks on a background job for his recipe assistant, and he needs to know when the loop can safely quit. He worries that a job marked as broken might spring back to life later.

The job is a dream in the Claude API's beta Dreams feature, an asynchronous job that uses past sessions to produce a reorganized version of a memory store. Its status, typed as `BetaDreamStatus`, shows where it is in its lifecycle and is one of `pending`, `running`, `completed`, `failed`, or `canceled`.

Three of these are final: `completed`, `failed`, and `canceled`. Once a dream has one of them, its status doesn't change again. Kenji's loop polls `GET /v1/dreams/{dream_id}`, keeps going while it sees `pending` or `running`, and exits on any of the three final statuses.